**Questions from the key-management team about Access Transparency**

These answers are for engineers who operate customer-managed encryption keys (CMEK) for Claude Platform and have been asked about Access Transparency, the feature that writes an `anthropic_access` event to the Compliance API Activity Feed for each human view of covered content by Anthropic personnel.

*Where does Anthropic's use of our key appear?*
It appears in your cloud KMS audit log: CloudTrail, Cloud Audit Logs, or Azure Monitor. Treat that log as independent evidence of key usage patterns.

*Can we count decryption entries to count human reads?*
No. Keys are cached briefly during operation, so a person's read does not necessarily cause a separate decryption entry. For a record of each access, read the Access Transparency feed.

*Does Access Transparency depend on our key?*
It does not require CMEK. The relationship runs the other way in one respect: attaching a key can turn Access Transparency on.

*What do we see if content leaves our key's protection?*
In rare cases Anthropic preserves content for a safety investigation and re-encrypts it outside your key. A distinct `cmek_preserve` event on the same feed records that step, and all other retained content stays under your key.

*If the KMS log cannot confirm each event, how do we check that the feed's record is unaltered?*
Use the organization's transparency log, which is in beta. It is a signed, append-only record of Access Transparency events recorded after the log was created. It supplies inclusion proofs and consistency proofs, and you verify both on your own infrastructure.